**Q: I heard an independent benchmark showed that Claude's built-in citations always beat homemade setups by 15%. True?**

Not as you heard it. The figure comes from Anthropic's own internal evaluations, reported in its June 23, 2025 announcement of Citations, the API feature that lets Claude reference passages in source documents. Anthropic said that Claude's built-in citation capabilities outperformed most custom implementations, increasing recall accuracy by up to 15%. Three qualifiers matter. The claim says "most" custom implementations and not all of them, 15% is an upper bound, and the measure is recall accuracy. The announcement listed Citations as available for the new Claude 3.5 Sonnet and Claude 3.5 Haiku.